**Q: I hold several patents. If I signed the claude-code-playground CLA, would I be licensing my whole portfolio to Anthropic?**

No, the grant is narrower. Section 3 of the claude-code-playground Individual Contributor License Agreement v2.2 applies only to patent claims licensable by you that are necessarily infringed by your contribution alone, or by its combination with the Work to which it was submitted. "Work" means the products that Anthropic, PBC owns or manages. For those claims, Anthropic, PBC and recipients of software it distributes get a perpetual, worldwide, non-exclusive, no-charge, royalty-free patent license to make, have made, use, offer to sell, sell, import and otherwise transfer the Work. It is irrevocable except as section 3 itself states.